Timing decides which call gives a file to a session in Claude Managed Agents (beta). For inputs known up front, list them when the session is created. For inputs that arrive while the session is running, attach them afterward, keeping in mind that 500 files per session is the supported maximum. In Python, the late route is `client.beta.sessions.resources.add(session.id, type="file", file_id=file.id)`, and the early route is the `resources` array of `client.beta.sessions.create()`:

```python
session = client.beta.sessions.create(
    agent=agent.id,
    environment_id=environment.id,
    resources=[{"type": "file", "file_id": file.id}],
)
```

Amazon Bedrock delivers files to sessions without Files API uploads.